**My plan was to have the Zoom plugin help me poll the Zoom API on a timer for changes. I assume polling is what it favors?**

It favors the opposite. For webhook questions, the rest-api skill of the partner-built Zoom plugin, found in Anthropic's knowledge-work-plugins repository, recommends an event-driven architecture over polling. Its answer pattern also tells Claude to show the signature/verification steps and the typical pitfalls. Verification is one of the common forum asks that the skill lists for Zoom webhooks, in the form of CRC or event verification. The skill leans on webhooks for recordings too, where it advises using them to trigger downloads.